Jarred Sumner's port of Bun from Zig to Rust ran as a series of Claude Code dynamic workflows, Anthropic reported. One workflow mapped the right Rust lifetime for every struct field in the Zig codebase. The next wrote every `.rs` file as a behavior-identical port of its `.zig` counterpart, with hundreds of agents in parallel and two reviewers on each file. A fix loop then drove the build and test suite until both ran clean. After the port landed, an overnight workflow addressed unnecessary data copies and opened a PR for each for final review.